**Q: My understanding is that the Claude TypeScript SDK cleans up any schema before sending it, so I can hand `output_config` a JSON Schema file full of `maxLength` rules. Right?**

Only partly. For structured outputs, the Python and TypeScript SDKs do handle constraints that the API doesn't support: they remove them from the schema sent to the API, then validate them client-side. But that handling applies to Pydantic models (Python) and Zod schemas (TypeScript).

A raw schema in `output_config`, like your file, is sent unchanged, with `maxLength`, `minimum` and similar unsupported keywords still in it. You have two ways forward: express the schema in Zod so that the SDK does the work, or delete the unsupported constraints from the raw schema and check them in your code.